"What access should I ask for?" writes a freelance developer hired by a hotel group. Her job is to connect the group's in-house text checker so that it approves or rejects staff prompts before Claude answers them.

The feature she needs is Inference hooks, and two conditions decide who can set it up. First, the hotel group must be a Claude Enterprise organization, because Inference hooks are available only to those organizations. Second, configuring them requires the `organization:manage` permission in claude.ai, and only the Owner and Primary owner roles hold that permission. She can build the AI security server, the HTTPS service that receives conversation transcripts and returns allow or deny verdicts. Unless she holds one of those two roles herself, an Owner or the Primary owner has to do the configuration.